`reason: scan_invalid_archive` on an `errored` content scan in the Claude Plugins API means that the scan refused or could not process a plugin version's archive. The fix is to change the files and store a new version. One cause is very repetitive content. Another is two file paths that differ only in letter case, Unicode normalization, or trailing dots and spaces, such as `Read.md` and `read.md` in a plugin synchronized from Git; rename one of them. Requests that send the `ce-plugins-2026-09-01` beta see hyphens in place of underscores.